A new install of a Claude Enterprise MCP tunnel stack goes back to its own procedure once the HTTP forward proxy is configured. If you began with Add a cluster or Add a host, resume those steps where you stopped. Otherwise follow Set up with Helm or Set up with Docker Compose, either from the start or from the point you had reached. The Helm or Docker Compose setup covers the remaining work, including revoking any setup token as soon as setup passes. An install whose setup failed is a different case and runs setup again.